**Merge when ready**, an option for pull requests in the Claude Desktop Code tab, turns on GitHub's auto-merge for the PR. In a local, SSH, or WSL session, Desktop requests a squash merge, unless the repository disallows squash merging or the base branch uses a merge queue. If the repository doesn't allow auto-merge, **Merge when ready** doesn't turn on, so enable auto-merge in the GitHub repository settings first.